**Q: I keep reading that effort matters in Claude Code, but I want to see it on my own machine. What's a fair way to test it?**

Run one prompt three times, in three separate fresh Claude Code sessions: once at low effort, once at the model's default, and once at max. Effort is the setting that tells the model how many resources (tokens, tool calls, turns) to spend on a task.

Launch each session in its own empty folder, created outside any repository. Use the same model and identical prompt text for all three runs, so the effort level is the thing that changes. You assemble the comparison by hand, because the `/usage` command reports only the session you are in. Write down each session's token total before you exit and start the next run.